**Replacing a Primary Owner in Claude for Government**

A replacement Primary Owner can be arranged in two ways when a Claude for Government organization no longer has one who can sign in. Ordinarily, the organization asks a tenant administrator to promote someone. If the organization manages its own billing account, that route is closed, and it contacts Anthropic to have a new Primary Owner appointed. During the gap, Owners and tenant administrators can continue to manage users and settings.